Anthropic's guide to prompt engineering for Claude covers one category of goal: success criteria that prompt engineering can control. A success criterion is a definition of what a good result means for a use case, and not all of them are best met by changing the prompt. Goals that are better reached another way lie outside the guide's focus. Latency and cost, which can sometimes be improved more easily by selecting a different model, show why the boundary exists.